**Q: What does my server actually send so MCP App widget copies in Claude can tell which one is newest?**

It stamps every tool result with an election key, which is a `{createdAt, seq}` pair. `createdAt` holds the server's wall-clock time, and `seq` is a monotonic counter. The pair goes in `structuredContent`, the typed JSON payload slot of an MCP tool result, next to whatever data the widget needs. A TypeScript tool handler for a cart returns it like this:

```ts
const seq = ++callSeq;
const createdAt = Date.now();
// ...
structuredContent: { items: list, seq, createdAt },
```

Here `callSeq` is a per-process counter, which is fine for a demo; a production server should derive the key from something durable. Widget copies compare these keys in the supersession pattern, and older ones disable themselves.